PDF uploads to the Claude API fall outside the technique of rescaling returned coordinates. That technique begins with the pixel width and height of the uploaded image, computes the size Claude processed, and converts each point back to the original. With a PDF, the pages are rasterized server-side at dimensions you don't control, so that starting measurement is unavailable. For coordinates on PDF content, rasterize the pages to images in your own code and resize them to fit the model's limits before sending.